Nine tools give Claude its view of a Pine Labs merchant's payments data. In alphabetical order they are `get_bin_details`, `get_merchant_success_rate`, `get_order_details`, `get_payment_link`, `get_plans`, `get_presentation`, `get_settlement`, `get_subscriptions` and `search_transaction`. All of them ship in the plugin that connects Claude to a Pine Labs merchant account, listed in the Claude marketplace under the name Pine Labs Payments Assistant.